MIT is the license to look for when checking the terms of Anthropic's pull request review plugin in the `claude-plugins-official` GitHub repository. The README at `plugins/pr-review-toolkit/README.md` gives that single word under its License heading. The plugin it covers is PR Review Toolkit, a collection of six specialized review agents.